Priya runs the internal tooling for a small logistics company and wants Claude Code to handle a recurring multi-step review job on its own. She has never written such a helper and would rather start from something that already works than from a blank file.

What she wants is an agent, an autonomous subprocess that handles complex, multi-step tasks independently. The agent-development skill in the plugin-dev toolkit (GitHub repository anthropics/claude-plugins-official) includes two working example files in its `examples/` directory:

- `agent-creation-prompt.md` is a template for AI-assisted agent generation.
- `complete-agent-examples.md` holds full agent examples for different use cases.

If Priya prefers to describe her need and have a configuration generated, she opens `examples/agent-creation-prompt.md`. If she wants to see finished agents before writing her own by hand, she reads `examples/complete-agent-examples.md`.